The device system document is one of the metadata documents that every Allotrope Simple Model (ASM) output must include, according to the ASM schema overview in the instrument-data-to-allotrope skill of Anthropic's bio-research plugin. Its `equipment serial number` field holds the serial of the main instrument, and `product manufacturer` holds the vendor name. A third field, `device document`, is an array listing sub-components such as probes and pods.